# Troubleshooting Claude Science in a HIPAA organization

These entries are for Owners of organizations with HIPAA compliance enabled that have chosen to set up Claude Science (beta). None of the settings below changes its status: Claude Science isn't HIPAA eligible or covered by the Business Associate Agreement (BAA), protected health information (PHI) must be kept out of it, and only members who don't use PHI in Claude should have access.

**Interactive viewers, comments or the LaTeX editor are missing.**
Check that **Artifacts** is on in **Organization settings**, since these three features depend on it. Applying the unified HIPAA configuration can turn **Artifacts** off.

**Skills is off, and nobody turned it off.**
The unified HIPAA configuration can switch off **Skills** too, and Claude Science set-up calls for it to be on. For both **Skills** and **Artifacts**, review what your BAA covers before you turn them on.

**Plugins can't look things up on research sites such as UniProt.**
Two toggles in **Organization settings > Capabilities** control this: **Allow network egress** and **Allow plugin-listed web requests**. An Owner turns on both and accepts the notices. Weigh two consequences first. Claude can then send data to those sites, and both settings apply outside Claude Science as well.

**Members want to run code on their own computers or over SSH.**
This is an option that an Owner can allow. In a HIPAA organization that has set up Claude Science, an Owner can let members run code on their own computers and over SSH.